**The `inline-tools-2026-09-15` beta and preserved thinking**

`inline-tools-2026-09-15` is a Claude API beta that gives a harness an append-only way to change tools. Under it, the harness appends a `tool_addition` carrying the new tool definition and leaves the existing tool list alone. Nothing earlier is rewritten, so `thinking` blocks already produced by a model such as Claude Fable 5.1 remain valid under the prefix check, which tests whether prior content changed. Editing the list directly would instead trigger `tool_schema_changed` or `tool_set_changed`.